The `display` field on the Claude API thinking configuration can be set so that nothing readable streams during thinking. This option can start the final text sooner. It does not shorten the thinking, which still runs in full; the only thing that can begin earlier is the text that follows it. Turning thinking off is a different lever, a tradeoff, whereas this one is a display setting.